The Anthropic account team provides the remaining setup steps for Enterprise Frontier Safeguards (EFS) on Claude Models on Google Cloud (Anthropic managed) and Claude Platform on AWS. You ask for them once an admin has accepted the terms. The team also gives the go-ahead: begin those steps only after it confirms that your organization can offer EFS to your customers.